Save anything important before ending a temporary conversation with Claude in incognito mode, because there is no way to return to it afterward. A draft email that Claude wrote there, for example, should be copied out first. The "x" in the upper right corner ends the session, and whether the click was deliberate or accidental, an incognito chat can't be reopened after it closes.